**Q: My tool's errors already say which function isn't defined. Isn't that enough for an agent?**

The agent in the Claude Cookbook "Tool evaluation" sample report (September 10, 2025) asked for more than that. The sample calculator tool returned errors of the kind you describe, and on the pH task the agent's feedback said the messages indicated missing functions but gave no alternatives and no guidance on what syntax was supported. It recommended more helpful error messages that suggest the correct syntax. On that task the agent tried `log10`, `ln` and `log`, hit errors on each, and made 16 calculator calls in total. The notebook's Python agent loop sets `model = "claude-sonnet-4-6"`, and its prompt asks the agent to comment on errors met during tool use.